"AI Fluency for small businesses" is a Claude Academy resource for small business owners and their staff. Its purpose is to help them build practical skills for collaborating with AI, and it does so with the 4D Framework, which stands for Delegation, Description, Discernment, and Diligence. It is one of the three resources listed under "Start here" in the "Claude for small business" collection.